**Moving subtitle translations to bulk submission**

Thousands of film subtitles wait for translation at a localization agency. Its live Claude Messages API integration uses async tools for a slow glossary lookup: each request declares the wait tool, which Claude calls to wait on a running call, and tool results carry `status`. An engineer copies those request bodies into a batch for the weekend, and on Monday they have all ended with `errored` results.

Batch processing isn't available with async tools. Inside a batch, any request that includes the wait tool or `status` ends with an `errored` result.

The agency therefore has two paths. Jobs that depend on the slow lookup go to the Messages API directly, through the agency's own async tool loop. Jobs submitted as a batch leave out both the wait tool and `status`.